Choosing the inference geo for just one session is possible in Claude Managed Agents without editing the agent, which is the stored, versioned configuration that sessions reference. The choice is made when the session is created, and that is also the moment it gets checked: the requested geo is validated against the geos that the workspace permits, held in `allowed_inference_geos`. To make the request, create the session with an `agent` object of type `agent_with_overrides`, override `model` with an object, and set `inference_geo` inside it. That `model` object fully replaces the agent's, so include any other model setting the session needs.